**Reading a `workflow_run.created` event**

`workflow_run.created` supplies the display data for a workflow run (an execution of an agent-written program) in Claude Managed Agents (beta). These are its run fields:

```json
{
  "type": "workflow_run.created",
  "workflow_run_id": "wrun_01J8XkN5uT3vHpLqRfWdY2",
  "name": "Find change-of-control clauses",
  "description": "Reads each contract and lists those that have the clause.",
  "phases": [
    { "id": "wrph_01Kd3b7c9", "name": "Reconcile the findings", "description": null }
  ]
}
```

`phases` is always present and can be empty. A `description` is `null` when the workflow gives none. The model writes the names and descriptions, which can repeat words from your request; the server can also assign the run's `name`.